**Three identity providers, three key sources: a WIF case study**

A company wants workloads from three systems to authenticate to Claude Platform through Workload Identity Federation (WIF). Each system's OIDC identity provider must be registered as a federation issuer, a resource with an `fdis_` ID. Anthropic needs each provider's signing keys, and the issuer's `jwks` field says where they come from. That field is a discriminated union, so its `type` value determines which other fields go with it.

**Case 1: GitHub Actions.** Its issuer URL is `https://token.actions.githubusercontent.com`, and it is registered with discovery. Discovery fits any provider that serves `/.well-known/openid-configuration` at its issuer URL. With the Claude Python SDK and an `org:admin` OAuth token:

```python
import anthropic

client = anthropic.Anthropic()
issuer = client.organization.federation.issuers.create(
    name="github-actions",
    issuer_url="https://token.actions.githubusercontent.com",
    jwks={"type": "discovery"},
)
print(issuer.id, issuer.name, issuer.issuer_url)
```

**Case 2: a provider with a public JWKS address.** The team knows the exact endpoint that holds the keys and wants Anthropic to use it. The value is `{"type": "explicit_url", "url": "..."}`.

**Case 3: a provider inside a private network.** Nothing on the public internet can reach it, so Anthropic has no address to fetch from. The team uploads the key set with `{"type": "inline", "keys": [...]}`.

**Later changes.** Any of the three can be read with `GET /v1/organizations/federation_issuers/{issuer_id}` and updated with `POST` to that path. The rules built on an issuer can block updates, however. If an issuer backs a federation rule with an `oauth_scope` other than `workspace:developer` or `workspace:inference`, an OAuth caller cannot update it. Should the company hang its `org:admin` automation rule on the GitHub Actions issuer, that issuer comes under this limit.